History takeover is the Claude SDK tool runner's escape from its default bookkeeping. Normally this beta helper appends the assistant message and any tool results to its own history after each tool-call turn. You take over by modifying the runner's messages inside the loop body, and three goals call for it: discarding a response to resend the turn, injecting a follow-up message, or constructing the tool result yourself. The method differs by SDK. Python uses `append_messages()`, while TypeScript uses `setMessagesParams()` or `pushMessages()`.